**Case names for `claude plugin eval init`**

The `name` argument of `claude plugin eval init` (Claude Code v2.1.269 or later) is an eval case name with fixed rules. Its first character must be a letter or digit, and the rest may be only letters, digits, `.`, `_`, and `-`. Names that Windows can't store, such as `con` or anything ending in `.`, are refused on every platform.

```bash
claude plugin eval init format-basic_1 --bare
```